**`platform_oauth_connection_granted` and `platform_oauth_connection_revoked`**

These two activity types belong to the feed at `GET /v1/compliance/activities` in the Claude Compliance API. `platform_oauth_connection_granted` means a member of the organization approved an OAuth app's request to connect, which created a new OAuth connection. `platform_oauth_connection_revoked` means that connection, which is the consent given to the app, was revoked, so the app can no longer get new tokens through it. Coverage of revocations is incomplete: a revocation made by the app, or by the organization that registered the app, is recorded, if at all, only in that registering organization.